**My hook does `exit 2` when the namespace is missing, which should fail the session immediately. Since I added the retry trap, it retries instead. What broke?**

The trap rewrote your exit code. In a shell `spawn-runner` hook, which starts on-demand runners for Claude Code self-hosted environments (public beta on Team and Enterprise plans), these lines turn any bare `exit 2` or higher into the retryable exit 1:

```bash
set -e
PERMANENT=; permanent() { printf '%s\n' "$*" >&2; PERMANENT=1; exit 2; }
trap 'rc=$?; [ "$rc" -eq 0 ] || [ -n "${PERMANENT:-}" ] || exit 1' EXIT
```

For an error that no retry can fix, call `permanent` with the reason, which prints it to stderr and exits 2:

```bash
permanent "namespace claude-runners does not exist"
```

Make that call from the main shell. It must not sit inside `$( )`, `( )`, or a pipe.